Cache writes, the tokens written into the prompt cache, have two prices on Claude Fable 5.2 and Claude Mythos 5.2, depending on the cache duration. A 5-minute cache write costs $10 USD per million tokens. A 1-hour cache write costs $16 USD per million tokens. Both models share these prices, and both figures sit above their $8 USD per million base input price.